Registration week floods a university's course-advising chatbot with questions about prerequisites and waitlists. The IT office runs it on Claude Opus 4.8 under a capacity commitment, and the upgrade plan assumes that arrangement will simply cover the new model.

The commitment is for Priority Tier, which Claude Opus 4.8 supports. Claude Fable 5.2 does not support Priority Tier, so changing the model ID to `claude-fable-5-2` moves the chatbot's traffic onto a model without it. An organization with a Priority Tier commitment has to plan capacity separately when it migrates.

For the university, that makes capacity its own line in the plan, settled before registration opens. The office should also check its Claude Fable 5.2 rate limits before moving production traffic.